**Q: I'm reading the README for Anthropic's Enterprise Search plugin and keep running into things like `~~chat` and `~~cloud storage`. Are those typos or broken formatting?**

They are placeholders, and they are intentional. The README for Enterprise Search, a plugin in Anthropic's knowledge-work-plugins repository, uses `~~chat`, `~~email` and `~~cloud storage` to refer to categories of tool. For example, `~~chat` is the category where the plugin finds messages, threads, channels and DMs, and `~~cloud storage` is where it finds docs, sheets, slides and PDFs.

If a placeholder is unfamiliar, or you need to check which tools are connected, the README points you to the plugin's `CONNECTORS.md` file.